**Which events does a Zoom Virtual Agent host app handle?**

Four events are listed by the virtual-agent skill of the Zoom plugin for Claude: `open`, `close`, `engagement_started` and `engagement_ended`. The host app is the web or mobile application that embeds the Zoom Campaign SDK (`zcc-sdk.js`), and reacting to these events is step five of the skill's seven-step lifecycle. By then the app has waited for readiness, registered its event callbacks, and started or shown the engagement. The name `open` appears twice in that lifecycle: in step four, alongside `show`, as a way to start or show the engagement, and in step five as one of the events.